**Q: I listed two servers in `mcp_servers` and assumed Claude would pick up their tools automatically. The request fails validation instead. Why?**

Listing a server isn't enough. With the Claude API's MCP connector (beta `mcp-client-2025-11-20`), every server in `mcp_servers` must be referenced by exactly one `mcp_toolset` entry in `tools`, and omitting that entry is rejected as a validation error. Each toolset's `mcp_server_name` must match a `name` in `mcp_servers`. Two servers therefore need two toolsets, as in these Python arguments to `client.beta.messages.create(...)`:

```python
mcp_servers=[
    {"type": "url", "url": "https://example/docs", "name": "docs"},
    {"type": "url", "url": "https://example/tickets", "name": "tickets"},
],
tools=[
    {"type": "mcp_toolset", "mcp_server_name": "docs"},
    {"type": "mcp_toolset", "mcp_server_name": "tickets"},
],
```

Check also for a typo between the names and for two toolsets that point at one server.